# Review: forwarding rules for a Claude Code gateway

A team submitted these rules for an LLM gateway that carries Claude Code traffic in the Anthropic Messages format to `api.anthropic.com`:

1. Forward only the `anthropic-*` headers and body fields observed in testing.
2. Insert a house-style block at the start of the `system` array.
3. Join all `system` entries into one string.
4. Set a single `content-type` on all responses, including a planned Amazon Bedrock route.

**Rule 1: change.** An allowlist built from today's traffic strips the header or field of the next capability, and that capability breaks on the Claude Code release that introduces it. With an Anthropic-format upstream, pass `anthropic-*` request headers and request body fields through unchanged. The exception is a non-Anthropic upstream, such as Amazon Bedrock or Google Cloud's Agent Platform, where the gateway is responsible for bridging the schema difference.

**Rule 2: remove.** Claude Code begins its system prompt with a short attribution block, which must remain the first entry. Once another block is added or moved ahead of it, the model sees the attribution block and it joins the prompt cache key. Send the `system` array on exactly as it arrived.

**Rule 3: remove.** When a merged block starts with the attribution header, `api.anthropic.com` treats all of it as attribution and drops whatever was merged in, including the remaining system prompt. Leave the block in its own array entry and keep `system` as an array.

**Rule 4: split by format.** Streamed Anthropic Messages-format responses return `text/event-stream`. Amazon Bedrock-format responses return `application/vnd.amazon.eventstream` unmodified, and a different type fails the request.